**Pre-flight checklist: packaging a document for Claude API citations (Python)**

A `document` block is the part of a Messages API request that holds material for Claude to cite. Work through these checks before sending one.

1. **Is the format accepted?** The `document` block doesn't support types such as .docx and .xlsx. Convert those files to plain text and put the result directly in the message content. A .csv or .md file is plain text already, so it can also be uploaded with an explicit `text/plain` content type.

2. **Will the document go inline or by reference?** It can sit in the message (text, base64 or URL), or it can be uploaded through the Files API and named by `file_id`. Plain text has two routes, inline and `file_id`. A PDF has three: base64, URL and `file_id`.

3. **Does the `source` match the route?** Inline text belongs in `data` under a `text` source, and a local PDF sent inline needs a `base64` source. An uploaded file needs a `file` source, which looks identical for text files and PDFs and takes the `id` that the upload returned.

```python
import base64, pathlib

text_source = {"type": "text", "media_type": "text/plain", "data": "Plain text content..."}

pdf_base64 = base64.standard_b64encode(
    pathlib.Path("/path/to/document.pdf").read_bytes()
).decode()
pdf_source = {"type": "base64", "media_type": "application/pdf", "data": pdf_base64}

file_source = {"type": "file", "file_id": file_id}  # id from the upload
```

4. **Are citations switched on?** The block needs the `citations` field:

```python
block = {"type": "document", "source": text_source,
         "title": "Document Title", "citations": {"enabled": True}}
```

5. **Is citable text kept out of `context`?** A block can carry optional `title` and `context` fields, but Claude doesn't cite from `context`.